The port list in a database connection string can take two forms that a self-hosted Claude Managed Agents server accepts after an upgrade from any release: a single port, or one port for each host. URL-style strings have a further rule about the query, which is the text after `?`. It must not give a user, password, host, port, or database that differs from the one in the rest of the URL. When the two disagree, the query's value stays and the other one is deleted. Breaking either rule keeps the server from starting.